**Finding where a Claude Tag Bundle is attached in Slack**

To see which Slack channels and Slack workspaces have a given Claude Tag Bundle attached, an organization requests that Bundle's targets:

```
GET /v1/organizations/claude_tag/bundles/{bundle_id}/targets
```

Results come sorted by `created_at`, with the newest at the top. Ownership limits what appears: a channel or workspace is included only when the organization owns it, and an attachment to anything else has no Bundle Target, the record of an attachment. This operation in Anthropic's beta Organization API is List Bundle Targets.